**I curled my Zoom chatbot endpoint with a dummy event and got "Invalid webhook signature". I'm assuming my verification code is broken?**

No, that response is the one you want. According to the Team Chat webhook guide in the Zoom plugin (anthropics/knowledge-work-plugins), a manual curl POST to a chatbot webhook endpoint is expected to fail signature verification, and "Invalid webhook signature" is the correct result.

Every webhook that Zoom sends carries an `x-zm-signature` header and an `x-zm-request-timestamp` header, which your server uses to confirm the request came from Zoom. The guide's test request sets only a content type:

```bash
WEBHOOK_BASE_URL="http://YOUR_DEV_HOST:4000"

curl -X POST "$WEBHOOK_BASE_URL/webhook" \
  -H "Content-Type: application/json" \
  -d '{"event":"test"}'
```

Since that request isn't signed by Zoom, your endpoint should reject it.